**The 3-day range when chat and session tags are grouped with another tag**

Three days is the longest range for a usage or cost report that groups by a chat and session tag plus a second tag of either kind. Claude Platform's Usage and Cost Analytics API treats that mix as if another dimension were present, which also means `1h` and `1m` buckets are unsupported. The request can hold five tags in total, with project tags and chat and session tags sharing that allowance, while the separate five-dimension cap on `group_by` ignores them. The group-by value that triggers this is `tags.claude_apps[<key>]`, in the beta `analytics-usage-cost-2026-08-24`.